**The `anthropic-version` header on List Spend Limit Increase Requests**

`anthropic-version` is an optional string header accepted by the List Spend Limit Increase Requests endpoint, which is part of the Claude API's beta organization group. The example call for the endpoint sets it to `2026-10-21`. That call also sends an `Authorization` header with a Bearer value read from the `ANTHROPIC_API_KEY` environment variable.

```bash
curl https://api.anthropic.com/v1/organizations/spend_limit_increase_requests \
    -H 'anthropic-version: 2026-10-21' \
    -H "Authorization: Bearer $ANTHROPIC_API_KEY"
```